# Spot the flaw: three inferences about Claude data retention

Each inference below starts from something true and reaches a conclusion that does not follow.

**"We run Claude on a cloud marketplace platform, so the cloud provider is the data processor."**
The hosting brand does not settle this. Anthropic is the data processor for Claude Platform on AWS, for Claude Models on Google Cloud (Anthropic managed), and for Claude in Microsoft Foundry, just as it is for the Claude API at `api.anthropic.com`. The cloud provider holds that role on two other offerings: Amazon Bedrock and Claude Models on Google Cloud (Google managed).

**"Claude is Anthropic's model, so Anthropic's retention page tells us our controls on Amazon Bedrock."**
Who built the model is a different matter from who processes the data. Since the cloud provider is the processor on Amazon Bedrock, the equivalent controls appear in Bedrock's own data retention and compliance documentation. The Google managed version of Claude Models on Google Cloud works the same way, which makes the words in parentheses, "Anthropic managed" or "Google managed", worth reading carefully.

**"This Claude API feature does not seem to store prompts, so zero data retention (ZDR) covers it."**
Storage needs do vary among Claude APIs and features, and a feature that has no need to store customer prompts or responses might be eligible for ZDR. Possible eligibility is not confirmed coverage, and the feature eligibility table is where coverage is listed. A feature that necessarily stores data is handled under a different principle: Anthropic designs it for the smallest possible retention footprint.